To stop an appointment assistant from mistyping names, a developer at a physiotherapy clinic plans to list the week's patients as the only allowed values for a tool field, so that Claude has to choose from the list.

Strict tool use in the Claude Messages API, enabled with `strict: true`, compiles a tool's JSON Schema into a grammar that limits what Claude can write. That compiled schema is the wrong place for such a list. As of October 2026, compiled schemas don't get the same protections for protected health information (PHI) as prompts and responses do. PHI has to stay out of four parts of the schema: property names, `enum` values, `const` values and `pattern` expressions.

The developer can still use strict tool use. She declares the field as a plain `{"type": "string"}` under a generic property name and leaves patient details out of the schema.